**"Unblocking Code Review with Claude Managed Agents"**

"Unblocking Code Review with Claude Managed Agents" is a notebook in the anthropics/claude-cookbooks repository, at `managed_agents/CMA_review_pull_requests.ipynb`. It builds the same steps as the pull request review crew, natively on Claude Managed Agents. The README of the pr-review-crew quickstart sends readers to it when they want each step's tools in the cloud sandbox. That differs from the quickstart's own `CREW_RUNTIME=managed` adapter, in which every tool still runs in your own job.